A developer at a small tutoring company is building a Windows desktop app in C++, and students need to see a tutor's shared screen inside the app's own window. She wants working examples before she writes anything.

The Zoom plugin covers this case. It is a partner-built Claude plugin in Anthropic's knowledge-work-plugins GitHub repository, made for planning, building and debugging Zoom integrations. Among its files is a Windows guide to screen share subscription in the Zoom Video SDK, where subscribing means receiving another user's share stream. The guide gives C++ code for two approaches. With the Canvas API, the SDK renders the shared screen directly to a window handle. With the Raw Data Pipe, the app processes the frames itself.

The guide is at this path in the repository:

```
partner-built/zoom-plugin/skills/video-sdk/windows/examples/screen-share-subscription.md
```